`IZoomVideoSDKVideoHelper` is the video helper in the Zoom Video SDK for Linux, and `getVideoHelper()` on the SDK object (`video_sdk_obj` here) returns it. The Zoom plugin's Linux guide in anthropics/knowledge-work-plugins uses it to start video, stop video, rotate the application's own video with an argument of 90, and fetch the list of cameras as a vector of camera devices.

```cpp
IZoomVideoSDKVideoHelper* video = video_sdk_obj->getVideoHelper();
video->startVideo();
video->stopVideo();
video->rotateMyVideo(90);
IVideoSDKVector<IZoomVideoSDKCameraDevice*>* cameras = video->getCameraList();
```